`branch` is an optional parameter of `claude://code/new`, the link that opens the Claude Code new-session composer in the Claude mobile apps for iOS and Android. It pre-selects a branch, and it requires the `repo` parameter, which names the GitHub repository in owner/name format. The account must have Claude Code access for the link to work.

```
claude://code/new?repo=anthropics%2Fclaude-code&branch=main
```